**Default system prompt recording (Claude Agent SDK for Python)**

The system prompt is, by default, built once per session: Claude Code creates it on the session's first request, records it, and reuses the recording on every later request, even after a resume. Edits to a custom prompt, or to the `append` text on the `claude_code` preset, take effect only once the session is compacted or a new session starts. Before Claude Code CLI 2.1.265, a session with an `append` or custom prompt recorded it only when `snapshot` was True. Setting `snapshot` to `False` (CLI 2.1.257 or later) rebuilds the prompt per request.